The only thing separating trial runs from paying users at a résumé-rewriting service is a team agreement to test after midnight. Developers want to experiment in daylight, and all traffic goes through one Claude API setup.

Claude Platform workspaces, which divide API usage inside one organization while billing stays centralized, fit this. Create three:

| Workspace | Purpose |
| --- | --- |
| Development | Testing and experimentation with lower rate limits |
| Staging | Pre-production testing with production-like limits |
| Production | Live traffic with full rate limits and monitoring |

To lower Development's limits, open Rate limits in the Claude Console, select the workspace from the **Workspace** dropdown menu, and click **Edit** next to a model. A workspace with no limits set matches the organization's limits. Workspace limits can't raise the organization's limits, which always apply across all three workspaces.